**Q: 0.75 MB seems like an odd number for a default. Any logic behind it, or should I just bump it?**

It satisfies two constraints. The default content limit for Full content Claude OpenTelemetry spans (the ones that include prompts and responses) is large enough for a 200k-token context window of English text, and small enough to stay below the 1 MB request limit that many observability platforms and proxies enforce.

Whether to change it depends on your pipeline. If your platform takes bigger payloads, raise the limit or remove it so long prompts and responses stay intact. As a sizing guide, a full 1M-token context window calls for about 4 MB. If the platform, or a proxy sitting in front of it, rejects large requests, go lower than the default.